An aquarium maintenance log lets hobbyists dictate water readings, and Claude records them through a function that takes a tank name, a temperature and a pH value. To catch arguments that don't fit the expected shape, the developer wrote a patch-up layer that reshapes each call before saving it.

The Claude API has a feature for this need, called strict tool use. Each tool has an `input_schema` that describes the input object it accepts. Putting `strict: true` on the tool's definition makes the inputs Claude sends follow that schema. The developer adds the setting to the definition of the logging tool, and to any other tool definitions whose inputs should follow their schemas.

Failures during execution are a separate matter. If the log's database is down when a well-formed call arrives, the app still reports it with a `tool_result` block whose `is_error` is `true`.